Unclear instructions, an inaccurate description, a missing or misplaced file, and a skill that Claude invokes at the wrong time are all problems worth catching before a custom skill is uploaded to Claude. Each one has a matching check: reread skill.md for clarity, compare the description with the situations where the skill should apply, make sure the files it references are where they belong, and run example prompts to see whether invocation is appropriate. Together these make up the testing to do before uploading.